**Q: I heard TestChimp MCP pairs with a Claude Code plugin and stores its data in the United States. Is that accurate?**

Yes, both points match what TestChimp MCP's Claude marketplace listing says. On the plugin, the listing states that TestChimp MCP "works best with the TestChimp Claude Code plugin." That wording recommends the plugin without calling it a requirement. On location, the listing states "Data is hosted in the US." TestChimp MCP is the listing for TestChimp, a QA platform for coding agents that is used to plan, write, run and maintain tests from Claude.